`rustls-no-provider` and `native-tls` are the two alternatives to the default `rustls` feature in the Anthropic Rust SDK (the `anthropic` crate, public beta). The default supplies TLS through rustls with aws-lc-rs as its crypto provider. `rustls-no-provider` works like it, except that your program installs the crypto provider. `native-tls` also works like it, but uses the system's TLS library. A further feature, `http2`, adds HTTP/2 where the server supports it.